**Q: I'm in Bypass permissions mode. Claude still keeps stopping for approval on our internal company site. Bug?**

No. In the Browser pane of Claude Desktop's Code tab, Auto and Bypass permissions modes normally skip the permission card that asks you to approve a new external site, but some kinds of sites are an exception. On financial sites, high-risk sites, and internal company sites, Claude might ask for your approval even in those two modes. Sometimes it asks for each action, so several prompts in a row on the same site can be normal.